**Reconnaissance-then-action**

Reconnaissance-then-action is the pattern that Anthropic's webapp-testing skill prescribes for a dynamic web app whose server is already running. It has four steps, carried out with Playwright:

1. Navigate and wait for `networkidle`.
2. Take a screenshot or inspect the DOM.
3. Identify selectors from the rendered state.
4. Execute actions with the discovered selectors.

Selectors are thus taken from the page as it has actually rendered, and the actions come last.